An IT administrator at a publishing house keeps every service address as a complete URL in one provisioning script. She wants her developers' Claude Code installs to reach Microsoft Foundry the same way, without trimming the address down to a short name. Her first draft adds the URL and leaves the older short-name line in place as a fallback.

Claude Code has a variable for the full endpoint, `ANTHROPIC_FOUNDRY_BASE_URL`, but the fallback has to go. Claude Code accepts only one of `ANTHROPIC_FOUNDRY_BASE_URL` and `ANTHROPIC_FOUNDRY_RESOURCE`, the variable that holds a bare resource name such as `my-resource`. She sets the first and removes the second:

```bash
export ANTHROPIC_FOUNDRY_BASE_URL=https://my-resource.services.ai.azure.com/anthropic
unset ANTHROPIC_FOUNDRY_RESOURCE
```

Each developer then restarts Claude Code. Putting the URL into `ANTHROPIC_FOUNDRY_RESOURCE` isn't an alternative, since Claude Code refuses a URL or host name there.